Hours into a session, a satellite-imagery agent shrinks its conversation with compaction, which produces a summary. A tile-processing job is still in progress, and a cleanup routine wants to delete that job's call along with other old material.

The job is an async tool call on the Claude API: it was answered right away with `status: "running"`, and the hand-written loop will send its result later. After a compaction summary, these edits can fail the preserved-thinking prefix check:

- dropping or editing a call that was still running at that point,
- dropping or editing that call's latest result before that point.

The outcome of a failed check depends on the model. The cleanup routine should skip the running call and its latest result, leaving both unchanged. Sending the late result when the tiles finish passes the check.